**Handover memo: who does what in our Go inventory assistant (Claude API, beta streaming tool runner)**

The assistant streams Claude's answers to a terminal and looks up stock levels through a tool. It is built on the Go SDK's streaming tool runner, which is in beta. This memo divides the responsibilities.

**The runner's share.** It puts together each streamed message and runs the tool calls that the message contains, so our code has neither of those tasks. It is created like this:

```go
runner := client.Beta.Messages.NewToolRunnerStreaming(tools, anthropic.BetaToolRunnerParams{BetaMessageNewParams: params, MaxIterations: 5})
```

**Our share: the two arguments.** `tools` is a `[]anthropic.BetaTool` that includes the stock lookup. The other argument is an `anthropic.BetaToolRunnerParams`, which holds the request in its `BetaMessageNewParams` field and takes `MaxIterations`. We pass 5.

**Our share: the second tool entry.** The stock lookup has `EagerInputStreaming` set, and for that reason it appears twice. It is in `tools` like any runner tool, and it is also in `params.Tools` as a `BetaToolParam`. The `BetaToolParam` is where the field is set, and its other values repeat the tool's `Name()`, `Description()` and `InputSchema()`. It is not a leftover duplicate, and any further tool that needs the field requires an entry of the same kind.

**Our share: checking input.** The runner does not test a tool's input against the schema. The lookup's handler, the function that executes the tool, therefore examines the input first: it confirms that the product code our schema asks for is present and well formed before it queries stock. That check stays in the handler.